Felix, a Slack workspace administrator at a nonprofit, runs a script to edit Claude Tag settings on a channel and gets HTTP 403. His first guess is that the API key is to blame, but he wants to be certain before asking for a new one.

A 403 from the Claude API's beta Update Slack Channel endpoint, `POST /v1/organizations/claude_tag/slack_channels/{id}`, can come with any of four endpoint-specific codes. The code is the value of `error.details.error_code` in the response body:

- `api_key_scope_missing`
- `claude_tag_writes_not_enabled`
- `compliance_configuration_restricted`
- `organization_level_scoped_api_key_required`

Only two of the four names mention an API key, so the status alone doesn't confirm his guess. Felix should print the response body, read the code and include it when he reports the problem. The endpoint can also return the Claude API's general HTTP errors.